Claude Tag connectors added by an admin are credentials for Claude that belong to the agent identity and not to any person. Personal claude.ai connectors are a separate kind, and they apply in one-to-one DMs. There is one more case in Slack channels: Claude can use a member's own connectors for that member's own tasks, but only after the member allows it.